**Two values during a trial, one value afterward**

A trial rollout of a plugin in Claude Enterprise uses two values at once: the organization as a whole has no access (`not_available`), and the trial group has something like `auto_install`. After launch only the organization-wide value should remain. Members of a group that still has its own value keep that value in place of the organization's, so testers left on `available` would stay there after the wider change. In the Plugins API, the step that finishes the rollout is removing the group's installation setting once the organization-wide one is set.